**Fallback credit tokens and the `resumption` setting**

A fallback credit token is different from a resumption token. It comes from a Claude API request that was made without Resumable Messages, the beta feature for resuming a turn. For that reason, the retry that carries the fallback credit token has to be sent without `resumption` as well. When a request has a fallback credit token and no resumption token, the API answers with a 400 `invalid_request_error` whose `error.details.error_code` is `resumption_token_required`.